**I'm on the finance side and not a Claude admin. Can I see how our Claude Tag spending is trending and where it's heading?**

Yes, provided you have permission to view the Analytics dashboard, which is all the page requires. Go to `claude.ai/analytics/claude-tag`, the dashboard's Claude Tag section. Pick a period, and it reports total spend, projected spend, a breakdown by channel, and a breakdown by kind of work.

The page is read-only and has no controls, so you can't adjust anything from it. If the trend suggests a limit should change, an admin does that on the usage page at `claude.ai/admin-settings/usage/claude-tag`.